The promptable, company-held path of Enterprise Frontier Safeguards (EFS) for customer traffic (beta) applies when two things are true. End users can send open-ended prompts and get open-ended output, and the company serving Claude holds the key and the safety data bucket. Each customer must be eligible for EFS on this path. The company onboards customers by getting each one's user profile approved by Anthropic, a user profile being the API record that sets that customer's requests apart. Not every approved company can offer EFS for a promptable offering.